Every time Mei restarts her notebook, the vectors for her recipe collection vanish from memory, and she dreads waiting through the whole preparation step again. She has been leaving her laptop on overnight to avoid it.

Persistence is built into `ContextualVectorDB`, the Python class from the Claude Cookbook guide on contextual retrieval (published September 13, 2024). Its `save_db` method writes three things to a pickle file, which is Python's serialized object format: the embeddings, the metadata and the query cache serialized as JSON.

```python
data = {
    "embeddings": self.embeddings,
    "metadata": self.metadata,
    "query_cache": json.dumps(self.query_cache),
}
```

The file lives at `./data/{name}/contextual_vector_db.pkl`. After a restart, `load_db` reads all three values back. If the file is missing, `load_db` raises `ValueError` with the message "Vector database file not found. Use load_data to create a new database." In that case Mei has to call `load_data` to build a new database.